**Q: Some days I only have a few minutes. Can the law-student plugin in anthropics/claude-for-legal give me just a handful of flashcards, and how does it pick them?**

Yes, that is the `--session <n>` mode of the flashcards skill, which runs a focused session of N cards. It is meant for requests like "let's do 5 cards on Contracts", or for this command:

```
/law-student:session Contracts 5 --flashcards
```

The skill loads `~/.claude/plugins/config/claude-for-legal/law-student/study-plan.yaml` if that file exists and reads `session_history` for the subject. Cards you previously marked wrong come first, then due cards, then new cards. They run one at a time through the `--drill` flow: question, your answer, the card's answer, your self-assessment.